**Reading before writing**

"Reading before writing" is environment inspection applied to file operations in Claude agents. Environment inspection means letting Claude observe its environment, and for files it means that Claude needs to understand what a file currently contains before it can modify the code there. The step may seem obvious, yet it is critical, and many developers overlook it when they build agents. An agent that edits code should have Claude read the target file first and make its changes afterward.